# Timeline: Where `review-pr` Fits in the Life of a Pull Request

The `review-pr` command of the PR Review Toolkit plugin, in anthropics/claude-plugins-official, suggests three points in development at which to run it. Its tips favor an early start, before the pull request (PR) is created and not after. At each point, space-separated arguments called review aspects control what is examined.

**Before committing.** Write the code, run the general and error handling reviews, fix any critical issues and then commit.

```
/pr-review-toolkit:review-pr code errors
```

**Before creating the PR.** Stage all changes and run the full review. All critical and important issues should be addressed, and specific reviews run again to verify, before the PR is created.

```
/pr-review-toolkit:review-pr all
```

**After PR feedback.** Make the requested changes, run targeted reviews based on the feedback, verify that the issues are resolved and push the updates. Targeting follows the tip to use specific aspects when the concern is known. These three commands review only comments, review only test coverage and error handling, and simplify code after it has passed review:

```
/pr-review-toolkit:review-pr comments
/pr-review-toolkit:review-pr tests errors
/pr-review-toolkit:review-pr simplify
```

**After each run.** The output template is a "PR Review Summary" that lists findings in the form `[agent-name]: Issue description [file:line]`, with headings for Critical Issues, Important Issues and Suggestions, followed by Strengths. Its Recommended Action list sets the order of work: critical issues first, important issues next, suggestions for consideration, and a re-run of the review after the fixes. The tips agree that high-priority issues come before lower-priority ones.